**Safety Case and Transcript storage** routes two things at once from a workspace's **Enterprise Frontier Safeguards** card (the feature is in beta): Safety Cases and Transcripts, the readable copies of prompts and responses. Both go to the same bucket, and you can't choose one without the other. On Claude Platform on AWS and on Claude Models on Google Cloud (Anthropic managed), the setting is required.